During a move to single sign-on, a radio broadcaster's IT developer builds a status board with two lanes: login attempts that have started but not finished, and account changes arriving automatically from the company's identity system.

Each lane matches an `actor.type` in the Compliance API Activity Feed. An action that happens before sign-in completes, such as `sso_login_initiated`, has the type `unauthenticated_user_actor`. Its fields are `unauthenticated_email_address`, `ip_address`, and `user_agent`, so the board reads the address from that longer field name.

A change that an identity provider such as Okta, Microsoft Entra ID, or JumpCloud pushes through SCIM directory sync has the type `scim_directory_sync_actor`. It carries `workos_event_id`, `directory_id`, and `idp_connection_type`. The last one holds values like `OktaSCIMV2` or `AzureSCIMV2` and is nullable, so the second lane needs a fallback label for when it is `null`.